**Q: If MCP now has events, is `notifications/resources/updated` going away? Do I need to rewrite my resource watching?**

No. SEP-3415, the Model Context Protocol (MCP) Events Extension proposal (created 2026-10-05, status Final), leaves `notifications/resources/updated` unchanged. It defines events as a separate primitive from resources, intended for domain-specific occurrences that do not map to a specific resource, such as a P1 incident being created for a service.

A server MAY implement resource watching through events if that suits it, but the two mechanisms are independent. Your existing resource update notifications keep working as they are, and adding events is a separate choice. The SEP records the design as accepted; the current MCP specification holds the authoritative requirements.